A backend developer got tired of approving git commands one at a time, so she added two broad entries to her project's settings file to pre-approve them. Now Claude Code flags both entries at startup.

The entries are `Bash` allow rules, permission rules that approve matching shell commands without a prompt:

```text
Bash(git * main)
Bash(git -C * status *)
```

Claude Code raises its "has a wildcard before the rest of the command" warning when a `*` in a `Bash` allow rule comes before a later word that determines which command it is, as in both of her rules. Since v2.1.246, it looks for this shape in settings files, in managed settings, and in `--allowedTools` or `--settings` flag values. She can narrow the rules to forms such as `Bash(git checkout main)` and `Bash(git status *)`.